**Using an entry's `path` to bound your search**

`prefix_binding_mismatch`, reported in the Claude API's `input_transformations` array under the beta header `thinking-binding-controls-2026-08-01`, marks a thinking block whose preceding content differs from what it recorded. Take the `path` of the first such entry, for instance `messages.3.content.0`. Compare `system`, `tools`, and `messages` up to that point with the conversation as it stood when Claude produced that block. When the array lists every thinking block in the conversation, begin with `system` and `tools`. This applies to models with preserved thinking, such as `claude-opus-5-5`.